An e-book conversion service lets Claude run its formatting tools. The converter writes thousands of font warnings to the error stream, which the developer's handler either drops or forwards in full, while a quiet `mkdir` sends back an empty string.

The Python bash handler in Anthropic's orchestration mode example for the Claude API covers all three cases. It joins stdout and stderr, substitutes "(no output)" for silence, and clips long results so that a runaway command cannot flood the context window:

```python
TOOL_RESULT_MAX_CHARS = 8000

output = (proc.stdout + proc.stderr).strip() or "(no output)"
if len(output) > TOOL_RESULT_MAX_CHARS:
    output = (
        output[:TOOL_RESULT_MAX_CHARS]
        + f"\n(truncated at {TOOL_RESULT_MAX_CHARS} chars)"
    )
```

Here `proc` is the finished subprocess. The first 8000 characters survive, followed by "(truncated at 8000 chars)", which marks the result as incomplete. The handler limits output only; commands still run without a sandbox.